**Seeing an MCP tool's errors before users do**

"No room has the ID 7" is an error that developers wrote for their `book_room` tool, and it explains the failure without further digging. An error saying that `day` should be a valid date, triggered by the input `tomorrow`, is just as direct. Claude receives such messages from the MCP server whenever a call fails. To read them before a staff member runs into one, break each tool intentionally, with an invalid input or a nonexistent room, using the MCP Inspector.